While writing a validator for her company's Model Context Protocol (MCP) 2026-07-28 servers, Hye-jin has to decide what to flag when a server returns its list of tools. Her first version accepts any payload containing tools and rejects any key it does not recognise.

Both choices conflict with `ListToolsResult`, the result of a `tools/list` request:

```ts
interface ListToolsResult {
  _meta?: ResultMetaObject;
  resultType: string;
  nextCursor?: string;
  ttlMs: number;
  cacheScope: "public" | "private";
  tools: Tool[];
  [key: string]: unknown;
}
```

Four fields are required: the string `resultType`, the number `ttlMs`, `cacheScope` with one of its two values, and `tools`, an array of `Tool` definitions. Only `_meta` and `nextCursor` are optional named fields. The last line permits additional keys, so Hye-jin's validator should let unfamiliar ones pass and report a missing required field.